**How to lay out an eval case for a Claude Code plugin**

These steps build one test case by hand for `claude plugin eval`, which needs Claude Code v2.1.269 or later.

**1. Find the eval directory.** The whole suite lives under the plugin's eval directory, which is `evals/` unless you configured a different one.

**2. Make one directory for the case.** A directory is treated as a case once it contains a `prompt.md` or a `case.yaml`. To group related cases, nest them under a directory that has neither file.

**3. Write the prompt.** In `prompt.md`, the frontmatter carries case and run fields and the body is the prompt.

```markdown
---
tags: [release]
runs: 3
---
Draft release notes for the changes in this project.
```

**4. Add at least one grader.** A grader is a pass/fail check on what Claude produced. Each file `graders/<name>.md` defines one, with its type and options in the frontmatter and its rubric in the body. A case that has no grader doesn't load: it fails with an `invalid case.yaml` error that names `graders`.

**5. Add optional files as needed.** `case.yaml` holds `context.*` fields, or it can define the whole case in one file. A `mocks/` directory in the case holds mocks for that case only. Fixtures, scripts and transcripts that `case.yaml` references go in the case directory too.

```text
evals/
└── release/            # group, not a case
    └── draft-notes/
        ├── prompt.md
        └── graders/
            └── mentions-fixes.md
```

**6. Ignore the output.** Every run writes `results/<timestamp>/` inside the eval directory, with `aggregate-result.json` and `report.html`. Add `results/` to `.gitignore`.